**Typo in the condition operators?**

*Reviewing our Anthropic CMEK policy in AWS KMS. One condition says `StringEquals`, the other `StringEqualsIfExists`. Copy-paste slip? I was about to make them match.*

Leave them as they are. The workspace-limited `AllowAnthropicCMEKCrypto` statement for a customer-managed encryption key (CMEK) uses two different operators on the KMS encryption context. `StringEquals` applies to the organization ID, and `StringEqualsIfExists` applies to the compartment IDs that identify permitted workspaces:

```json
"Condition": {
  "StringEquals": {
    "kms:EncryptionContext:anthropic:org_uuid": ["<ORGANIZATION_UUID>"]
  },
  "StringEqualsIfExists": {
    "kms:EncryptionContext:anthropic:compartment_uuid": ["<COMPARTMENT_UUID>"]
  }
}
```

In your review, confirm that `org_uuid` holds your Anthropic organization ID and that `compartment_uuid` lists every workspace that uses the key. A key that already protects data also needs one more statement in its policy.